File attachments and @mentions are two ways to bring files into a Claude Code prompt. For attachments, the CLI takes images by paste or drag, and the Claude Desktop Code tab takes images and PDFs. For @mentions of files, both interfaces provide autocomplete, with one exception: Desktop doesn't autocomplete in the first message of a cloud session.